Starting on a specific version skips the fallback notice

Each morning Oleg, a contractor working in a client's Amazon Bedrock account, gets a message that Claude Code's default Opus model isn't available. The account does have Opus 4.8, and he would be happy simply to use that.

He can start the session on that exact version:

```bash
claude --model us.anthropic.claude-opus-4-8
```

On Amazon Bedrock and Google Cloud's Agent Platform, starting on a specific Sonnet or Opus version pins it as the session's default for the matching alias, here the short name `opus`. The startup check, which tests whether the default model is available, skips the built-in default being replaced and shows no fallback notice. Setting `ANTHROPIC_MODEL` or the `model` setting has the same effect as `--model`.

Version matters: before Claude Code v2.1.211, the check still ran and could show a notice even when a session model was explicitly configured.